**`next_page` and `data` in List remote sessions**

`next_page` is the pagination token that the Compliance API's `GET /v1/compliance/apps/sessions/remote` returns beside `data`, the array of remote sessions (Cowork sessions in Anthropic-managed cloud environments). Passing it as the `page` query parameter retrieves the next page. It is null when no rows exist after the current page. The token is opaque: it should not be parsed or stored long-term, because its format may change without notice.

```json
"next_page": "page_AAE..."
```